An architecture firm's drawing-review agent relies on a consultant's Claude organization, which the firm has already set up as trusted. Sandbox code uses the consultant's key for two jobs: reading a session and kicking off a Claude Code routine. The developer expects trust to cover both.

It covers only the first. In Claude Managed Agents (beta, header `managed-agents-2026-04-01`), the Claude API restricts calls from cloud sandboxes with `limited` networking, and some calls fail when "another organization" owns the credential. Access tokens and API keys from trusted organizations don't count as belonging to another organization, except when a call triggers a Claude Code routine. The session read is therefore not treated as a cross-organization call, while the routine trigger still is.

The developer should move the routine call out of the sandbox. Trust also doesn't help with calls that fail with a key from any organization, such as deleting a memory store.